The Connectors menu in a Claude chat can switch off a connected app, meaning a service linked to Claude, for a single conversation. To reach it, click the "+" in the lower left of the chat and hover over Connectors, then toggle the app off. Claude won't use that app for the conversation where it was disabled. The toggle covers that one conversation, unlike disconnecting the app entirely.